Something looks wrong on the dashboard of a real-estate listing writer. The app sends its Claude API requests to `claude-opus-5-6`, with fallback set up so that other models can take a declined request. Yet a refusal in the log carries a different model's name, and the developer wonders whether the primary model was ever called.

This is what the response looks like when every model in the fallback setup declines. What comes back is the last model's refusal, and the `model` field names that last model. Among the reasons a refusal survives fallback, this one is the most common.

So the developer should read `model` on a response whose `stop_reason` is `refusal` before assuming a misconfiguration. The app can then retry on another model in its own code, if the refusal's category allows it.